**Q: So the Common Room call-prep skill mostly builds its briefing from web searches, right? That's what I assumed.**

It's the other way round. In the Common Room plugin's call-prep skill, Common Room data drives the prep and web search only adds recency. The web check runs after the Common Room research, looking for anything newer than that data. It uses two query patterns:

```
"[company name]" news
"[full name]" "[company name]"
```

The first covers the last 14 days and looks for funding, launches, leadership changes, layoffs and partnerships. The second looks for attendees' recent articles, posts, talks or podcasts. A significant item, such as a new round or a major hire, goes in the Signal Highlights part of the prep, and the rest is mentioned briefly.